**`max_tokens` bounds more than the answer**

`max_tokens`, on a Claude Messages API request carrying the `compact_20260112` edit, limits the compaction summary in addition to the reply. That edit turns on threshold compaction, the beta feature (header `compact-2026-01-12`) that summarizes older context when input tokens reach a trigger. A small number therefore leaves no space for a lengthy summary. Anthropic's Python examples for Claude Opus 5.6 use `max_tokens=16000`:

```python
# Also caps the summary, so leave room for a long one
max_tokens=16000,
```